Anyone on Dmitri's team can ask their agent to watch a Slack channel for new messages. While building the MCP (Model Context Protocol) server behind this, he notices that a signed-in intern could simply type the name of a channel they were never invited to.

The MCP Events extension, specified in SEP-3415 (created 2026-10-05), closes this gap at subscribe time. A client subscribes with an event type name and arguments, such as a channel. When the caller is authenticated, the server MUST verify that the principal, meaning the identity making the request, has permission to subscribe to that event type with those specific arguments. A Slack server, for example, verifies that the user has access to the specified channel. Dmitri's check has to look at the arguments as well as the event type, and a failed check is answered with `Forbidden`.